An automation developer builds a chat command that ends a teammate's Claude logins, authenticating with an OAuth token instead of an API key. It works for most of the team but returns `403` for the person who handles user accounts.

The code in `error.details.error_code` is `cannot_sign_out_privileged_member`. The Claude API's Sign Out User endpoint, `POST /v1/organizations/users/{user_id}/sign_out`, sends it when the OAuth token cannot sign out the target because that member is either:

- a membership admin, or
- someone whose roles grant owner, user management, or identity and access management.

This code concerns OAuth tokens. The developer's command should recognize it and tell the caller that the member's privileges put them beyond this token's reach. The endpoint is in beta for Claude Enterprise organizations and requires the header `anthropic-beta: admin-user-sign-out-2026-10-08` on every request.